High, medium and low freedom each correspond to a different written form inside an Agent Skill. At the high level, Claude gets text-based instructions, such as a numbered list of code review steps. At the medium level, it gets pseudocode or a script with parameters, such as a report template with a format option. At the low level, it gets a specific script with few or no parameters, such as one exact migration command. "Freedom" here means how much latitude the instructions leave.